An engineer building a meeting-notes tool for a consulting firm sends a request to point a Claude workspace at the firm's own bucket. The response says that `inference_data_privacy` isn't a valid field. He rereads the spelling several times and finds no typo.

The cause to check first is a missing header. He is calling the Admin API attach request for External Storage, the bucket registered for customer-owned storage under Enterprise Frontier Safeguards (EFS), a beta feature of Claude Platform. Sent without the beta header, the attach request and the detach request both produce this message, which differs from the error that other setup requests give.

He adds the beta header and sends the request again. If the organization has EFS access, the header is present, and the invalid-field error persists, the next step is to contact the firm's Anthropic account team.